**Q: My guess is that in a claude-code-playground write-up, the story of failed attempts matters more than the polished prompt. Does the template agree?**

It does. In the entry README template of Anthropic's claude-code-playground repository, the "How it was built" section lists four items: Model, Prompt(s), Transcript and Iterations. Iterations is defined as what the author tried, what did not work, and what they changed, and the template singles it out with the words "This is the most useful part; do not skip it." The exact prompts are still required, either inline or in a `prompts/` folder, but the account of attempts and changes is the item the template marks as most useful.